# Turns fail after the host's AWS sign-in expires

Failing turns in a Claude Desktop SSH remote session on Amazon Bedrock can mean that the AWS sign-in for the host's profile has expired. They keep failing until the user opens a terminal on the Linux or macOS host and signs in to AWS once more, because Claude Desktop neither performs nor renews that sign-in. This concerns profiles that need a sign-in, in Claude Desktop 7.37095.0 or later. For a single sign-on profile, the tool the host must have is AWS CLI version 2.